A volunteer at a community garden has a spreadsheet of three hundred members. She wants them loaded into the group's email system, sorted into groups, and tagged with a detail the system has no built-in field for: each member's plot number.

With the Resend connector in Claude, she can run a CSV contact import; its tools include `create-contact-import` and `get-contact-import`. The connector can create, list, get, update and remove contacts, and it manages each contact's segment memberships and topic subscriptions, with `add-contact-to-segment` placing a person in an audience segment. For the plot number, Resend supports custom contact properties, which are custom attributes on a contact. The connector can create, list, get, update and remove these properties, so she asks her AI agent to create one for plot numbers, using `create-contact-property`.